**Decision guide: which work Rakuten sent to Claude Fable 5**

"As a large enterprise, we want to balance intelligence and cost," said Yusuke Kaji, Rakuten's General Manager of AI for Business, in an Anthropic article of July 2026. His team's approach can be read as a sequence of steps.

**1. Measure two numbers together.** The team tracked task completion ratio alongside cost per task.

**2. Ask whether extra capability changes the outcome.** Work where it did went to Claude Fable 5. Smaller models kept the rest.

**3. Consider what the model does differently.** Kaji's team named three behaviors that set Fable 5 apart from its predecessors:
- When the state of a task changed midway, it re-checked its assumptions and fixed a wrong one before acting on it.
- At each step it returned to first principles, re-validating against the original intent without being told.
- On ambiguous calls it matched the team's taste, even with minimal guidance.

**4. Account for efficiency and oversight.** Kaji said two things made the math favor Fable 5: it got more done with fewer tokens and fewer wrong turns, and it needed less hand-holding.

**5. Size the handoff.** "Before Fable, we had to break work into well-defined chunks for the agent to execute," Kaji said. With Fable 5 he could pass along a whole task and run several simultaneously. Mid-run self-correction made sign-off feasible for the first time, and what he delegated shifted from the task to the decision.